Tomás, a marketing specialist looking for a new role, wants his finished Claude Academy course on his professional profile and a file to attach to applications. He has drafted an email to support asking for a certificate and taken a screenshot as a stopgap.

He can discard both. Each completion badge he has earned already appears on the Your learning page at academy.claude.com, and support has nothing to send him.

On Your learning, Tomás opens the badge and picks one of two options. Download PDF saves a copy he can attach to an application. Add to LinkedIn places the badge on his LinkedIn profile. The badge also has a public verification link, which he can share so that others can confirm it's genuine.